A pharmacologist reads the five practice inputs that Claude invented for her personal benchmark, her small test of whether AI is improving at her work. They are plausible, but tidier than anything her lab produces.

Claude Academy's beta course "AI Fluency for Scientists" offers an optional step for this: replace made-up inputs with real ones, since material from her own work makes the results mean more. She can swap one input or all five. In the same chat, she sends:

```
Replace the input for item [the item number] with this real one, and update what a passing answer looks like:

[your real input, pasted as text]
```

One warning applies. The benchmark is later saved as a skill, and the pasted material is saved inside it, so she should use only what her own data-sharing rules allow.